`role_user` is the resource name in the Zoom Contact Center OAuth scopes for changing role membership, separate from the `role` resource used for roles themselves. The granular scopes reference in the partner-built Zoom plugin for Claude lists `contact_center:write:role_user:admin` for Assign a role and `contact_center:delete:role_user:admin` for Unassign a role. List users of a role has a third scope, `contact_center:read:list_role_users:admin`.